**The Corporate Legal Plugin: An Overview**

Corporate Legal is a plugin offered in the Claude marketplace at claude.com/marketplace/plugins/corporate-legal. Its listing describes four kinds of work. The plugin runs mergers and acquisitions (M&A) diligence at scale with cited tabular review. It builds disclosure schedules and closing checklists. It drafts board consents and minutes in house format, meaning the format that the user's own organization uses. It also tracks entity compliance deadlines across jurisdictions.

Seven named components appear as included on the listing: ai-tool-handoff, board-minutes, closing-checklist, cold-start-interview, customize, deal-team-summary and dataroom-watcher. Two of them show how far the plugin's scope ranges, from transaction review to governance paperwork.

On the transaction side, ai-tool-handoff deals with cases where a bulk-review tool is already in use. According to the listing, it detects Luminance, Kira or a similar tool and passes the high-volume clause extraction to it. It then QAs (quality-checks) what that tool returns, following a trust level set in a configuration under `~/.claude/plugins/config/`.

On the governance side, board-minutes produces draft minutes for board or committee meetings in the user's house format. The listing says that it auto-detects upcoming board and committee meetings from the user's calendar, and that it asks for the agenda along with any slides or pre-read materials.